**Each new transcript page gives me a fresh cursor, so the 24-hour clock restarts every time on the Compliance API, correct?**

It doesn't. On `GET /v1/compliance/apps/sessions/local/{session_id}/messages`, which returns the transcript of a session that ran on a user's machine, `page` cursors expire 24 hours after the first page of the walk. The count starts at the beginning of the walk, not at the most recent page you fetched.

Resending the same cursor is right for short backoff retries within a run. If you set a session aside, for example after a retention overrides 503 or a customer-managed key problem, and come back on a later run, drop the saved cursor and start that session's walk over without `page`.